The Mathematics sequence of the `k12-lesson-differentiation` skill tells Claude to send four Learning Commons Knowledge Graph calls as one parallel batch after the standard resolves, each with its full parameters:

```
find_standards_progression_from_standard(caseIdentifierUUID, direction="backward")
find_standards_progression_from_standard(caseIdentifierUUID, direction="forward")
find_misconceptions_for_standard(caseIdentifierUUID, subject="Mathematics")
find_learning_components_from_standard(caseIdentifierUUID)
```

Batching works because all four depend only on `caseIdentifierUUID`, the identifier extracted from the resolved standard. The Illustrative Mathematics lesson-materials lookup is not part of the batch; it has its own lookup modes and teacher confirmation.